Thirty suggested edits to a README are waiting for an open-source maintainer, who wants to see only the ones she has not decided yet and to undo one she approved by mistake. The playground plugin in Anthropic's claude-plugins-official GitHub repository describes a panel for this in its document-critique template. The suggestions panel on the right has four filter tabs, All / Pending / Approved / Rejected, and its header shows the count for each status. Pending gives her the undecided items. Every suggestion card shows a line reference such as "Line 3" or "Lines 17-24", the suggestion text, action buttons, and an optional textarea for user comments. The buttons are Approve / Reject / Comment, or Reset if the suggestion is already decided, so the mistaken approval has a Reset button on its card.